`onChatMsgNotification` is the callback of the Zoom Meeting SDK's `IMeetingChatCtrlEvent` interface that is called when a new chat message arrives. It receives an `IChatMsgInfo* chatMsg` and a `const zchar_t* content`. The Windows example in the Zoom plugin for Claude reads the message only after confirming that both pointers are non-null:

```cpp
void MeetingChatEventListener::onChatMsgNotification(
    IChatMsgInfo* chatMsg,
    const zchar_t* content
) {
    if (chatMsg && content) {
        // Get sender information
        unsigned int senderId = chatMsg->GetSenderUserId();
    }
}
```